**Q: Code review checklist time. For a service that retries Claude refusals on a second model, what should I look for to keep costs down?**

Anthropic recommends four habits for fallback credit, the Claude Platform beta that bills a retry's previously cached tokens at the cache read price:

1. Every request that could be refused carries the beta, `fallback-credit-2026-07-01`. Otherwise the refusal has no credit token.
2. The retry goes out within 5 minutes, before the token expires.
3. The code continues from the partial response where possible, so the fallback model writes only the remainder and finished server tools aren't charged again.
4. Best-effort retries are monitored. They succeed at normal price when the token fails, so log `usage.fallback_credit.status.reason` to learn why.